**Q: I'm reading about the `replayDlq` worker in the Zoom plugin's fallback architecture. My understanding is that it puts a failed message back on the topic first and acknowledges it only afterward. Is that the order?**

Yes. `replayDlq` is the example worker for the dead letter queue (DLQ), which holds failed messages, in the Zoom plugin's reference "Distributed Meeting Creation and Event Processing with Fallbacks" (anthropics/knowledge-work-plugins). It receives a batch of up to 100 messages. Each one is moved back to the topic with a `replayedAt` timestamp added, and only then acknowledged. When no topic is passed, the default is `'meeting.create.delayed'`.

```ts
export async function replayDlq(
  dlq: { receiveBatch: (n: number) => Promise<any[]>; ack: (msg: any) => Promise<void>; moveBack: (topic: string, msg: any) => Promise<void> },
  topic = 'meeting.create.delayed',
) {
  const failed = await dlq.receiveBatch(100);
  for (const msg of failed) {
    await dlq.moveBack(topic, { ...msg, replayedAt: Date.now() });
    await dlq.ack(msg);
  }
}
```